**Consent records, local rules and the scope of retail AI governance**

When a retailer personalizes customer experiences, it should keep audit trails showing consent status, and its legal team should help define the requirements that apply in its own markets and jurisdictions. These practices sit within a framework spanning brand safety, accessibility, advertising standards and customer data privacy, where GDPR and CCPA/CPRA are examples of the relevant regulations. The aim is to meet privacy and consumer protection rules and still allow rapid experimentation, according to Anthropic's Enterprise AI Transformation Guide for Retail.